Four Python packages get installed before the Claude Cookbook's audio-transcription example from April 10, 2024 does any work: `requests`, `ffmpeg-python`, `deepgram-sdk` and `anthropic`. Only the Deepgram SDK is installed with `--upgrade`. The notebook, which transcribes a recording with Deepgram and then asks Claude for interview questions, installs them with these lines:

```python
%pip install requests ffmpeg-python
%pip install deepgram-sdk --upgrade
%pip install requests
%pip install anthropic
```

These lines make up the cell under Step 1, titled "Dependencies".